**Locating file IDs in a Skills response**

Finding the ID of a file that a Claude Skill generated means looking deeper into the response than the standard Messages API would suggest, since the two structures differ. The path given in the CLAUDE.md of the Skills cookbook in anthropics/claude-cookbooks is `bash_code_execution_tool_result.content.content[0].file_id`. Developers need not walk that path by hand. The cookbook's `file_utils` module, which includes `download_all_files` as well, deals with the beta structure through `file_utils.extract_file_ids(response)`.